An engineering team whose organization already uses zero data retention (ZDR) with the Claude API is building an internal design-document assistant. Engineers wait with no text while Claude reasons, and the lead wants a short status line on screen. Before adding it, she checks whether the feature is eligible for ZDR.

The feature she needs is thinking titles, which stream brief lines saying what Claude is working on. Thinking titles are in beta on the Messages API and are eligible for zero data retention. One condition comes with that eligibility: restrictions apply to Covered Models, so she should check whether the assistant's model is one of them.

To enable titles, the team streams each request, sets `thinking.display` to `"titles"`, and sends the beta header `thinking-display-titles-2026-12-01`.